**Memory aid: rebuilding the Google Cloud advisor model list by subtraction**

Recalling which models the advisor tool supports on Claude Models on Google Cloud (Anthropic managed) takes one rule and one checksum. The advisor tool lets a faster executor model ask a higher-intelligence advisor model for guidance mid-generation, and Google Cloud lists it for the Messages API in beta.

**The rule.** Start from the Claude API's Messages API list of 19 models and remove Claude Mythos Preview. What remains is exactly the Google Cloud list, because Mythos Preview is the only model on which the two differ.

**The checksum.** Count by family as 3 + 3 + 6 + 4 + 2 = 18.

- **Fable, three:** Claude Fable 5.2, Claude Fable 5.1 and Claude Fable 5.
- **Mythos, three:** Claude Mythos 5.2, Claude Mythos 5.1 and Claude Mythos 5.
- **Opus, six:** Claude Opus 5.6, Claude Opus 5.5, Claude Opus 5, Claude Opus 4.8, Claude Opus 4.7 and Claude Opus 4.6.
- **Sonnet, four:** Claude Sonnet 5.6, Claude Sonnet 5.5, Claude Sonnet 5 and Claude Sonnet 4.6.
- **Haiku, two:** Claude Haiku 5.5 and Claude Haiku 4.5.

**Patterns worth noticing.** Fable and Mythos share the version numbers 5.2, 5.1 and 5. Sonnet's versions are the Opus versions without 4.8 and 4.7. Opus and Sonnet both begin at 4.6, while Haiku is the only family with a 4.5 entry.

**Using the checksum.** A copied list with 19 names may have kept Claude Mythos Preview from the Claude API list. One with 15 names and no Mythos matches the list for Claude Platform on AWS. The Google Cloud list records which models are supported for the tool on that platform, and it does not assign them executor or advisor roles.